**Q: Does Anthropic use Claude Managed Agents itself, or does it only point to customers?**

Anthropic names one internal use: it states that its own sales team runs its inbound on Claude Managed Agents. That statement sits alongside the outside examples Anthropic gives for the product, which are Notion, Rakuten, Asana, Vibecode and Sentry. Managed Agents is Anthropic's suite of composable APIs for building and deploying cloud-hosted agents at scale, and it launched in public beta on the Claude Platform on April 8, 2026.